**When omitting the security mod from `prependPlugins` has no effect**

In exactly one kind of Claude Code session, dropping the built-in security mod from a `prependPlugins` list fails to remove it: a Cowork cloud session that requests its managed settings from its organization. Such a session has the mod seated by default and keeps it despite the omission. Everywhere else, the organization's own list, which sets out the plugins placed above a person's installed ones, settles the mod's seat each time a reload happens. The mod is `sec-default`.